**Why fan-out agents can start up to 5 seconds late**

In a Claude Code dynamic workflow, agents launched together in a fan-out may begin as much as 5 seconds after the first one. This is deliberate. Claude Code lets one agent go first and keeps its matching siblings waiting until that agent starts responding, so the group can read one shared cached prefix instead of every agent processing it from scratch. The siblings are then let go at the same moment. The upper bound on this wait is `CLAUDE_CODE_WORKFLOW_PREFIX_STAGGER_MS` (default `5000` milliseconds); a value of `0` disables it.